# The `BetaAPIKey` object

Disabling a key through the Claude API's beta Disable API Key endpoint (`POST /v1/organizations/api_keys/{api_key_id}/disable`) returns a description of that key, called a `BetaAPIKey` object. It has eleven fields: `type`, `id`, `created_at`, `created_by`, `expires_at`, `key_type`, `name`, `partial_key_hint`, `principal`, `scope` and `status`. The first never varies, since `type` is always `"api_key"`.

**Recognizing the key.** Besides its `id` and `name`, a key can be recognized by `partial_key_hint`. This is a partially redacted form of the key, for example `sk-ant-api03-R2D...igAA`. The field can also be `null`, so a display built on it needs a fallback.

**Its lifetime.** Two fields hold RFC 3339 datetime strings, such as `2024-10-30T23:58:27.427722Z`. The moment of creation is in `created_at`. The moment of expiry is in `expires_at`, which is `null` for a key that never expires.

**Its state.** The `status` field takes one of four values: `"active"`, `"archived"`, `"expired"` or `"inactive"`. The last of these is the status of a disabled key.

**Its origin.** The actor that made the key appears in `created_by`, an object with an `id` and a `type`. That `type` is either `"user"` or `"service_account"`. Some keys have no recorded creator, and for them `created_by` is `null`. Legacy keys, workload-identity-federated keys and system-created keys fall into this group.

Of the fields described here, `partial_key_hint`, `expires_at` and `created_by` may be `null`, whereas `created_at` and `status` always carry a string.